Bitrise MCP, a Claude marketplace plugin for managing mobile CI/CD (continuous integration and continuous delivery) on Bitrise, lists tools for stopping work, for caches, and for webhooks. The tool `abort_build` stops a build, and `abort_pipeline` stops a pipeline. Cache items are removed with `delete_all_cache_items`, while `create_outgoing_webhook` creates an outgoing webhook.